**Q: Is the MCP Infrastructure WG done once it ships a shared workflow, or does it care whether anybody uses it?**

Shipping alone doesn't meet the bar. A success criterion of the Model Context Protocol (MCP) Infrastructure Working Group is that maintainers use shared workflows for common tasks, and the group tracks two things about them: adoption and failures.

Shared workflows are the common tooling the group provides, for example for hosting, deployment, DNS, and supporting resources, and they should make resources easy to create, manage, and remove. Although adoption is tracked, the group can't force it on existing services: requiring migrations without agreement from a service's owners is out of scope.